**Q: Why do I see two different word counts quoted for a 1M-token Claude context window?**

They come from two tokenizers. A tokenizer is what splits text into tokens, and the current one was introduced with Claude Opus 4.7. On it, 1M tokens corresponds to roughly 555k words, or about 2.5M Unicode characters. Models that came before Opus 4.7 fit about 750k words into the same 1M tokens.

In other words, the newer tokenizer packs fewer words into each token, so a given text uses more tokens than it did before. A 650k-word collection would fit within 1M tokens by the older estimate and exceed it by the current one. Both figures are approximations.